Message queuing in Claude Managed Agents means that user events sent to a session are held on the server and processed in the order they were sent. A client therefore has no need to wait for the agent's response before sending another `user.message`. The feature suits chat bridges, where a person often types several quick follow-ups in a row.